**If I never set `allowed_callers`, who gets to call the web tools?** I've left it out of every tool definition so far and want to know what I'm getting.

The default depends on the tool version. On the Claude API, `allowed_callers` determines how a tool can be invoked. The value `"direct"` means Claude calls it itself. A code execution value such as `"code_execution_20260120"` means the call comes from inside a code execution container. A tool can also permit both.

With the field omitted, the `_20260209` versions of web search and web fetch accept the code execution caller only. Earlier versions, such as `web_search_20250305`, default to `["direct"]`. On models without programmatic tool calling support, the `_20260209` versions need `["direct"]` set explicitly, or the API returns a validation error.